**Keeping scheduled dashboard posts consistent**

If each scheduled post about your dashboards should read the same way as the last, say what the post should look like at the moment you schedule it. With Claude Tag, that means writing the output format into the Slack message to `@Claude` that creates the recurring dashboard check. "One line per service" is an example of such a format, placed alongside a schedule like "every morning at 7".